# Design Note: Controlling Which Commands and Skills Run in Our Claude Code Setup

**Background.** Our repository has custom commands in `.claude/commands/`, and Claude Code also supplies bundled skills of its own. A skill is a `SKILL.md` file of instructions. This note records how we control each group.

**Custom commands.** Claude Code has merged custom commands into skills. We do not need to rewrite our files, because they keep working. One consequence deserves attention: Claude can invoke them without a developer typing the command. For any command that a person should trigger, we add `disable-model-invocation: true` to the command file's frontmatter, which stops Claude from invoking it on its own.

**Commands that need more than one file.** When a command needs supporting files such as scripts, we convert it to a skill. Our deploy command moves as follows:

| Before | After | Typed as |
| :- | :- | :- |
| `.claude/commands/deploy.md` | `.claude/skills/deploy/SKILL.md` | `/deploy` |

The typed name stays the same because the folder name becomes the command.

**Bundled skills.** Most of these are available in every session. A few are tied to a specific feature, so a missing skill is not always a misconfiguration. As an example, `/workflow-authoring` appears only when dynamic workflows are enabled. Anyone who wants bundled skills off uses the `disableBundledSkills` setting.

**The `/doctor` exception.** Turning on `disableBundledSkills` does not remove the `/doctor` setup checkup, which remains typable. There are two ways to hide it: the `DISABLE_DOCTOR_COMMAND` environment variable, or an entry of `"doctor": "off"` under `skillOverrides`. Either one is enough.